# Worked example: paging through `resources/list` in MCP

This example follows a Model Context Protocol (MCP) client as it lists a server's resources under specification version 2026-07-28.

**Step 1.** The client sends a `resources/list` request with no cursor.

**Step 2.** Pagination starts with the server's response. It carries the current page of results and, when more results exist, an optional `nextCursor` field:

```json
{
  "jsonrpc": "2.0",
  "id": "123",
  "result": {
    "resultType": "complete",
    "resources": [...],
    "nextCursor": "eyJwYWdlIjogM30=",
    "ttlMs": 300000,
    "cacheScope": "public"
  }
}
```

The `nextCursor` field sits inside `result`, next to the `resources` array. Its value is a cursor, a string token that marks a position in the result set.

**Step 3.** To continue, the client sends another request and places that value in `params.cursor`. The field name changes from `nextCursor` in the response to `cursor` in the request:

```json
{
  "jsonrpc": "2.0",
  "id": "124",
  "method": "resources/list",
  "params": {
    "cursor": "eyJwYWdlIjogM30="
  }
}
```

This request is shortened. It leaves out the `_meta` request metadata, which has fields such as `io.modelcontextprotocol/protocolVersion`, `io.modelcontextprotocol/clientInfo` and `io.modelcontextprotocol/clientCapabilities`. Every real request MUST include the required `_meta` fields, and that covers both the opening request of step 1 and each follow-up.

**Step 4.** Steps 2 and 3 repeat as a loop. The server answers with a page plus a `nextCursor`, and the client replies with a list request that carries that cursor.